To reproduce a colleague's successful agent run, a developer at a real-estate marketplace downloads its transcript and looks for the setup: the opening instructions, the tool schemas and the connected servers. None of it is there.

Compliance API session transcripts record the exchange and not the configuration behind it. Both kinds, local (on a user's machine) and remote (in the cloud), leave out tool definitions and MCP server configuration. Local transcripts have two further omissions. The system prompt is absent, with a marker message standing in for it, and `text` blocks come without citation metadata.

Tool activity itself is included, alongside user prompts and assistant responses, so the developer can follow what the agent did. A parser for local transcripts should treat the marker message as a stand-in and not as real instructions, and it should not expect citations on `text` blocks.